# Troubleshooting: `claude/code_review` stays `fail` after findings are resolved

**Symptom.** In a repository that uses Claude Approvals, a lead resolved Code Review's findings (its review threads), yet `claude/code_review` still reads `fail`.

**Why.** A failed `claude/code_review` is one answer that stands for the whole pull request. It can change to `pass` with no new review, but only when every Important finding is closed and the person resolving is admitted by the `findings` lists of every changed file under a rule that compares the answer, as `claude/code_review = pass` does. One such file is enough to hold it at `fail` if its lists leave the person out, if it has `nobody`, or if it has no list.

**What to check in `.claude/approvals.yml`:**

1. *Is the `findings` key on a rule with an `if`?* The rule has to omit `if`.
2. *Does the rule cover the finding's file?* It must.
3. *Is the rule in the right policy file?* It belongs in the policy file that decides for that file.
4. *Do several lists apply?* A person's resolve alone closes a finding only if all lists applying to the file include them.
5. *Is the resolver an author?* The following configuration gives Code Review's findings to the `acme/leads` team but removes the pull request's authors, so a lead who wrote the change isn't admitted:

```yaml
# on a rule with no if, beside verdict
    findings:
      resolution:
        claude/code_review: [acme/leads, "!pr/authors"]
```

**Fix.** Write a list that admits the person for each file that lacks one. Add people sparingly, since anyone listed can pass a failed review by closing findings with nothing fixed.